A property-listings company changes its assistants in two ways. Staff edit some through an internal dashboard, and a CI job pushes others from definitions checked into the repository. The developer is unsure whether both paths should guard against overwriting someone else's change.

Claude Managed Agents (beta) leaves that choice to the optional `version` field on an agent update. Sent along, it makes the update apply only if the agent is still at that version.

For the dashboard, send it. Supplying `version` is the recommended default for interactive callers, and a stale edit then returns a 409. For the CI job, leave it out. Omitting it suits a declarative apply loop that owns the agent. In the Python SDK:

```python
# Dashboard
client.beta.agents.update(
    agent.id,
    version=agent.version,
    description="Drafts property listings.",
)

# CI sync
client.beta.agents.update(
    agent.id,
    description="Drafts property listings.",
)
```